Generated code, tests or documentation should follow the project's conventions, and the agent is told to check the file CLAUDE.md for them. The output should also include error handling, be well documented and clear, use clear, descriptive naming and offer comprehensive coverage. These expectations are written into the generation agent template, Pattern 2, of `system-prompt-design.md`, a reference in the agent-development skill of the plugin-dev toolkit in Anthropic's `claude-plugins-official` repository.